# Troubleshooting Claude Design: four known limitations that look like failures

Claude Design creates designs, interactive prototypes, and one-pagers on a canvas beside a chat with Claude. It is available on Free, Pro, Max, Ultra, Team, and Enterprise plans. Each symptom below matches a known limitation and has a workaround.

**An inline comment is missing from the page.** Inline comments are feedback notes left on the design itself, and occasionally they don't appear on the page. Open the comments view, where you can still see them.

**The browser lags or misbehaves with a very large repository.** A codebase can be added to a design as context, but very large repositories can bring lag or browser issues. Consider linking such a repository from Claude Code.

**Sharing settings can't be changed on a phone.** The Claude app for iOS and Android lets you ask for a design, view it full screen in the Artifacts tab, and edit it. Changing sharing settings is not possible there, so open the design in Claude on web or desktop.

**The wrong layer was deleted or cut.** The properties panel contains a list of layers, which are the text, shapes, and images inside an artboard. The Up and Down arrow keys move between its rows. Delete, Backspace, and cut (Cmd+X on Mac, Ctrl+X on Windows) act on whatever is selected on the canvas, and that might not be the row you moved to. Undo the mistake with Cmd+Z (Ctrl+Z on Windows). Then move to the intended row and press Return, which selects that layer on the canvas, before you delete or cut again.